A backend developer puts a Model Context Protocol (MCP) server in front of his team's invoice-processing workflow. Nobody needs to check status midway, so his single tool starts the workflow, loops until the upstream API reports an outcome, and then returns it.

SEP-1686, the tasks proposal created on 2025-10-20, acknowledged that this is possible: when active task polling is not needed, a server can fully wrap a workflow API in one tool call that polls for the result. It also named the undesirable implementation cost, which is that such a server exists only to poll other systems. Tasks offer call-now, fetch-later execution instead, with a task ID for querying state and results up to a server-defined duration after completion. The feature was experimental in the `2025-11-25` specification, and the draft specification moves it to the `io.modelcontextprotocol/tasks` extension (SEP-2663).